**Q: I want the host shown first in the gallery of my Zoom Meeting SDK app. I'm guessing slots count from zero, so the host gets 0? And is there a cap?**

Your guess is right. Positions passed to `AddVideoToOrder(userId, position)` are 0-based, and position 0 is the first slot in the gallery. The method belongs to `ISetVideoOrderHelper`, the Windows-only helper that batch-sets gallery video order. There is a cap as well: the Zoom plugin's Windows Meeting SDK guide gives a maximum of 49 positions.

Its example places the host first and two presenters after, in calls made between `SetVideoOrderTransactionBegin()` and `SetVideoOrderTransactionCommit()`:

```cpp
orderHelper->AddVideoToOrder(hostUserId, 0);      // Host at position 0
orderHelper->AddVideoToOrder(presenter1Id, 1);    // Presenter at position 1
orderHelper->AddVideoToOrder(presenter2Id, 2);    // Another presenter at position 2
```